**Can I define a type once and reuse it across a Claude schema?**

*Billing and shipping addresses have the same shape. I'd like to avoid pasting it twice, ideally by pointing at our hosted schema URL.*

Reuse works, but the URL doesn't. Claude structured outputs accept `$ref` with `$defs` or `definitions`, while an external `$ref` such as `'$ref': 'http://...'` returns a 400 error. Copy the address definition into `$defs` inside the schema you send and reference it from both fields. A definition that refers back to itself, making the schema recursive through `$defs` or `definitions`, also gets a 400.

Inside the definition you can use every basic type (object, array, string, integer, number, boolean, null), `required`, and `default` on any supported type. Some rules differ on Claude 5.5 and earlier models.